A market researcher preparing a pitch asks Claude to compare the ads of three pet-food companies, and two of them turn out to be missing from the competitor library. She would rather not answer the same question twice. The library is Spy Brands, part of the QuickDesign CLI (`@quickdesign/cli`), where missing brands are registered with `quickdesign spy add`.

The QuickDesign skill covers requests that implicitly involve several brands, such as "compare X, Y, Z's ads". It tells Claude to surface all of the misses in one `AskUserQuestion` prompt with a multi-select, instead of sending a separate prompt for each brand. It also tells Claude not to add multiple brands in one turn without asking. For the researcher, that means a single question listing both missing companies, answered once, before either one is registered.